**Q: How do I redact one specific memory version? Go, Anthropic SDK.**

Call `client.Beta.MemoryStores.MemoryVersions.Redact`, a beta method in the Anthropic Go SDK. Its arguments are a context, the ID of the memory version and an `anthropic.BetaMemoryStoreMemoryVersionRedactParams` value:

```go
var params anthropic.BetaMemoryStoreMemoryVersionRedactParams // fill in
version, err := client.Beta.MemoryStores.MemoryVersions.Redact(ctx, memoryVersionID, params)
```

The request is POST /v1/memory_stores/{memory_store_id}/memory_versions/{memory_version_id}/redact, and the result is a `*anthropic.BetaManagedAgentsMemoryVersion`, the same type that `Get` on this sub-service returns. Pass `memoryVersionID` as the positional string, not the memory's ID or the store's ID. `Redact` lives on `MemoryVersions` alongside `Get` and `List`, so don't look for it on `client.Beta.MemoryStores.Memories`.